# Postmortem: A Microsoft Foundry Workload That Missed the Claude Sonnet 4.5 Retirement

**What happened.** A document-summarizing job ran `claude-sonnet-4-5-20250929` on Microsoft Foundry. The model was deprecated on September 30, 2026 and retired on Anthropic-operated platforms on November 30, 2026. Once it was retired, the job's requests failed.

**First mistaken assumption: the date did not apply.** The team believed Anthropic's published retirement dates covered only the Claude API. They cover every Anthropic-operated platform: the Claude API, Claude Platform on AWS, Claude Models on Google Cloud (Anthropic managed), and Microsoft Foundry. When one of those four has a different date for a model, Anthropic's model deprecations page states that date alongside the platform's name.

**Second mistaken assumption: an email would arrive.** Anthropic gives at least 60 days' notice before retiring a publicly released model and announces the retirement on the deprecations page. The emails go to customers with active deployments of that model on the Claude API. Anyone on a cloud platform, including one that Anthropic operates, should look up the applicable dates instead of waiting for a message.

**Fix.** The job moved to `claude-sonnet-5-6`, the recommended replacement. Moving to another active model is also a valid migration. The active Sonnet models and their tentative retirement dates are:

- `claude-sonnet-5-6`: not sooner than December 21, 2027
- `claude-sonnet-5-5`: not sooner than September 28, 2027
- `claude-sonnet-5`: not sooner than June 30, 2027
- `claude-sonnet-4-6`: not sooner than February 17, 2027

**Process changes.** An owner now checks the deprecation documentation regularly. When a model in use becomes deprecated, the team tests the application thoroughly on the newer model well ahead of the retirement date and updates the code as soon as possible.